**Environment variables and MCP tools from a Claude Code mod**

To read or change an environment variable, a Claude Code mod writes the variable's name directly in its code as a string literal and passes it to `$.env.get` or `$.env.set`. To use a tool that a connected MCP server offers, the mod turns to `$.mcp.call`. Both sit on `$`, the first argument of every hook, known as the mods API.